Ingrid administers tooling for a finance team whose MCP server has long, auto-generated tool names. In Claude Code, `/mcp` lists a reconciliation tool, yet Claude can't call it. Every other tool on that server works.

Name length is worth checking. She runs `/mcp` in her session and selects the tool to see its full name, which has a form such as `mcp__<server>__<tool>`, then counts the characters. If the full name is longer than 128 characters, Claude Code leaves the tool out of the set it sends to Claude.

The omission is deliberate. The Claude API rejects a request that includes a tool with such a name, so dropping that one tool keeps the server's other tools working. To make it callable, the full name has to be shortened to 128 characters or fewer.